# Reviewer's checklist for a change to the Claude Security workflow

Use these questions when someone edits the GitHub Actions workflow that runs the Claude Security plugin on pull requests. Each one rests on the plugin's CI guide.

The first three protect the required status check, the check that blocks merges when it fails. The guide warns that such a check can turn green on a commit whose scan failed, for example through a manual run, a re-run, or another pull request that has the same head.

1. **Did `schedule:` or `workflow_dispatch:` enter the pull request workflow?** Both should live in a second workflow, and the job there should have another name.
2. **Is there more than one copy of the job on pull requests?** There should be one.
3. **Does any step take its name from a pull request's text?** None should.

The remaining questions concern external branches, meaning pull request branches in another repository, such as a fork.

4. **Was `dangerously_scan_external_branches: true` added?** This input lets the action proceed for every external branch. The guide says "We do not encourage it" and allows it only if a person with write access trusts the submitter. The better course is for that person to read the change and open a pull request from a branch of your repository.
5. **Are two GitHub settings still off?** They are "Send write tokens to workflows from pull requests" and "Send secrets to workflows from pull requests".
6. **Is every install or sign-in step guarded?** Steps of your own that precede the action also run for an external branch, so each such step should carry this condition:

```yaml
        if: github.event.pull_request.head.repo.full_name == github.repository || !github.event.pull_request
```